**Our idea is on the MCP roadmap, so it's locked in for the next spec release, right?**

No. A place on the Model Context Protocol (MCP) roadmap does not guarantee that a proposal is accepted, and it does not guarantee inclusion in a particular specification release.

The roadmap is where Core Maintainers, during release planning, publish priorities for the next six to twelve months, along with dependencies across working groups and SDKs. Since releases come every six months, that horizon can extend past the next release.

What alignment with the roadmap does give a proposal is review priority. The proposal still has to be reviewed and accepted, and then reach Final status and be merged by the soft freeze, 2.5 months before release.